The `minItems` keyword sets the smallest number of items in an array, and Claude structured outputs accept it with just two values, 0 and 1. This list of authors is valid:

```json
{ "type": "array", "items": { "type": "string" }, "minItems": 1 }
```

Any other value returns a 400 error, and so does every other array constraint. JSON outputs and strict tool use (`strict: true` on a tool) share this limitation. Some rules and limits differ on Claude 5.5 and earlier models.